**Sent a request, stored no reply: how it comes about**

A request to the Claude Messages API does not always add an `assistant` message to the history of an async tool loop. The response may have no content, in which case it is omitted and the loop keeps going. The loop may hit an error and halt before a response is stored. Or the response may stop early, which also halts the loop with nothing stored. All three outcomes leave the history in the same state, with tool results as its last message and no response following them.